**Q: Am I right that the CrowdStrike Falcon Fusion plugin checks the workflow YAML before it's imported, so I don't first learn about errors at deploy time?**

Yes, that matches its Claude marketplace listing. The CrowdStrike Falcon Fusion plugin validates workflow YAML locally before import, and the listing says this catches errors that would otherwise surface only at deploy time. Validation is against the Charlotte JSON schema. A second safeguard applies to the actions inside the workflow: every action gets a version constraint. The listing describes both practices as discipline that the plugin enforces to prevent common failures in Falcon Fusion workflows.